The `k12-lesson-differentiation` skill from Anthropic tells Claude to plan each Design page's height before writing it and to budget element heights, because anything rendered past a page's limits is cut off. Each page is filled before the next begins. A new page starts when the next task or section will not fit, or where the content file `differentiation.json` starts one. A writing space or grid that is last on a page runs down to the bottom margin, and the extra height goes to the space someone writes in, never to a header.